**Q: One job of ours only audits plugins and another one publishes them. Do both need full access to the Claude Enterprise Plugins API?**

No. Every call to the Plugins API needs an Enterprise Admin API key, but a key can hold the `read:plugins` scope, the `write:plugins` scope, or both. A scope is a permission attached to the key.

`GET` endpoints accept `read:plugins`, which suits the audit job that lists plugins and looks them up. `POST` and `DELETE` endpoints accept `write:plugins`, which the publishing job needs to upload. If the publishing job also reads the inventory, a key with both scopes covers it.

These two are not the only scopes that work: some endpoints accept other scopes as well, and two other scopes also allow reads.